**Four features on a ticketing team's checklist**

A concert-ticketing assistant on the Claude Messages API unlocks a refund tool partway through some chats, keeps conversations on message threads and uses server-side fallback. The team is also curious about inference hooks. Before adding a slow seat-reassignment job as an async tool, whose result can arrive later in the conversation, they ask what still works.

- **Mid-conversation tool changes** are supported, so the refund tool can still be added or withdrawn.
- **Message threads** are supported with limits. A thread is short-lived, so a continue request that carries a late result can return a 404 error with the code `thread_not_found`. The app recovers by replaying its own copy of the conversation, including the result, in a new create request.
- **Server-side fallback** is supported with limits.
- **Inference hooks** are available only to Claude Enterprise organizations.